Yuki is mapping an API's types into her company's internal client library. She sees that browser actions have settings that can be overridden, and she needs to know whether one shared object holds them or each action has its own.

The Claude Messages API defines config override objects per browser action. Four of the pairings are:

- `BrowserFindConfig` holds the config overrides for `find`.
- `BrowserFormInputConfig` holds them for `form_input`.
- `BrowserGetPageTextConfig` holds them for `get_page_text`.
- `BrowserHoldKeyConfig` holds them for `hold_key`.

Other browser actions have such objects too, for example `BrowserFileUploadConfig` for `file_upload` and `BrowserHoverConfig` for `hover`. Yuki should keep these types apart from the input types. `BrowserFindConfig` is the config override object for `find`, while `BrowserFindInput` is the input of a `find` call and carries its `query` and optional `tab_id`.